A project lead asks Claude Opus 5.6 to plan a database migration and gets a duration that looks too short for a human team, with no waiting periods between stages. Requesting a timeline and naming the people who will do the work addresses both gaps. For an assigned task, the model usually estimates as if it were the one working, and its plans might skip timelines. The rough figures derive from the writing speed that the API tells the model.